Usage logs for a running-coach app on `claude-opus-5-6` show an odd cluster: replies of two or three tokens with nothing to display, many of them just after the app returned a pace calculation. An automatic resend hasn't reduced them.

This is a known pattern in the Claude Messages API. An empty response has exactly 2–3 tokens, no content, and `stop_reason: "end_turn"`, the value for natural completion. It typically occurs when Claude determines that the assistant turn is already complete, particularly after tool results.

The resend fails for a related reason. One common cause is sending Claude's completed response back with nothing added: Claude already determined that it's done, so it remains done. The developer should drop the unmodified retry and check the message structure, removing any text blocks placed immediately after tool results. A continuation prompt in a new user message is the last resort.